# Glossary: multimodel terms on Claude Platform

**Effort sweep.** A run of the same tasks at several effort levels on one model. It comes before any second model, because most workloads are settled by it. When it shows a gap, the next step is to price the stronger model alone at low effort.

**Executor.** The smaller model that runs the loop in the advisor strategy and escalates on demand.

**Advisor strategy.** An arrangement in which the executor consults a frontier model for plans and corrections. It suits serial work that is hard in spots, for example a coding agent that takes many turns between a few real decisions. The more often the executor gets stuck, the more the frontier model costs.

**Advisor tool.** The beta feature that turns the advisor strategy on when added to a request. On Claude Managed Agents the equivalent step is giving the session an advisor. Claude Code supports the advisor tool as well.

**Orchestrator strategy.** The reverse control flow: the frontier model runs the loop, where it plans, dispatches and synthesizes, and hands off the bulk work. It suits genuinely independent files, documents or cases, especially more than one context window of them. Frontier cost follows how hard the pieces are to coordinate.

**Effort curve.** A model's score plotted against spend as effort changes. On Anthropic's internal agentic-coding benchmark, Claude Opus 5.5 at `high` with a Claude Fable 5.1 advisor landed about on Opus 5.5's own curve, so the advisor bought about what more effort does. That pairing consulted about 1.4 times per attempt and scored 90.1%, 1.7 points above the executor alone and at the edge of run-to-run noise. It cost $2.92 per attempt, about 2.1 times as much.